**Sequence of a merger model run**

The merger-model skill in Anthropic's anthropics/financial-services repository, part of its investment-banking plugin, moves through seven stages to judge whether an acquisition adds to (accretes) or reduces (dilutes) earnings per share, or EPS.

**Stage 1, gather inputs.** Claude collects data on the acquirer, the target and the deal terms.

**Stage 2, purchase price analysis.** The table begins with the offer price per share and its premium to the current price, then shows equity value. Adding net debt assumed gives enterprise value (EV). The implied EV/EBITDA and implied P/E multiples complete the table.

**Stage 3, sources and uses.** Funding is listed on one side as new debt, cash on hand and new equity issued. Spending is listed on the other as the equity purchase price, refinancing of target debt, transaction fees and financing fees. Both sides end in a total.

**Stage 4, pro forma EPS.** For each of Years 1 to 3, acquirer and target net income are combined with after-tax synergies, after-tax foregone interest on cash, after-tax new debt interest and after-tax intangible amortization to reach pro forma net income. Pro forma shares, pro forma EPS and accretion/(dilution) % versus standalone follow.

**Stage 5, sensitivity analysis.** Key assumptions are varied in tables.

**Stage 6, breakeven synergies.** Claude calculates the synergy level required for EPS neutrality in Year 1.

**Stage 7, output.** The results are delivered as an Excel workbook and a one-page summary.